**Q: Any tips from Anthropic's research-synthesis skill for writing up user research?**

The skill, which belongs to the Design plugin in anthropics/knowledge-work-plugins, lists three.

1. **Include raw quotes.** The skill's reasoning is that "Direct participant quotes make insights credible and memorable."
2. **Separate observations from interpretations.** An observation records what happened, such as how many users clicked the wrong button, while an interpretation is a judgment about it.
3. **Quantify where possible.** A count like "7 of 10 users" is specific, and a phrase like "Most users" is vague.

The report template for `/research-synthesis` reflects the first and third tips, since each theme has a slot for attributed quotes and another for prevalence as X of Y participants.